A product designer at a large retailer splits her week between the e-commerce group and the in-store experience group. Each has its own Claude organization, and everyone shares one company email domain. She worries that signing up will drop her into the wrong one, or that picking one shuts her out of the other.

Organization discovery, the Claude feature that surfaces a company's Team or Enterprise organization during sign-up with a work email, handles this case. When several organizations share an email domain and all are discoverable, the person signing up sees every one of them and chooses which to join.

Her choice isn't exclusive, either. One person can belong to multiple Claude Team or Enterprise organizations at once, so she can be a member of both groups' organizations.